**Timeline: A Zapier Connection During Small Business Onboarding**

The `smb-onboard` skill in Anthropic's Small Business plugin has an example file with a scenario called Branch C, for an owner whose tool has no native (built-in) connector but can connect through Zapier. The made-up owner is Priya, who has a two-truck HVAC repair company. Scheduling overload is her main headache, and her field-service tool, ServiceTrade, is presented as lacking a native connector while being available on Zapier. The sample session runs in this order.

1. **Headache.** Priya says that she can never tell what jobs are open until she is already at the shop.
2. **Choice.** Claude offers to connect ServiceTrade now or to start with Google Calendar and add ServiceTrade later. Priya chooses ServiceTrade.
3. **Connection (about 15 minutes).** The `build-connector` skill checks the connector directory and confirms that no native ServiceTrade connector exists. It finds the tool on Zapier with work-order actions and sends Priya a link. She clicks the link and signs in on Zapier's page.
4. **First result.** Claude runs the `business-pulse` skill and reports twelve open work orders, three of them unassigned. This step satisfies the pass criterion that Claude prove value immediately by pulling real work orders right after the connection completes.
5. **Second tool (about 2 minutes).** Claude proposes Google Calendar so that the crew's schedule can be seen alongside the work orders, and Priya connects it. The pass criteria forbid stalling this second tool while waiting for the Zapier connection to feel "finished."
6. **Wrap-up.** With both tools live, Claude says that it will return to the rest of the setup questions in a moment.